**How to bring Claude into a meeting with Claude Meetings**

Claude Meetings, in beta since Anthropic's announcement on November 12, 2026, lets Claude take part in video calls. These steps cover what to check before and after adding it.

**Confirm that your organization is eligible.** While the product is in beta, some organizations cannot use it. They include those with zero data retention (ZDR), a HIPAA-ready configuration, or customer-managed encryption keys (CMEK).

**Check whether it is switched on.** On a Team plan you can invite Claude by default, unless an admin has turned the option off. On an Enterprise plan an admin has to turn it on first, either for the whole organization or for part of it.

**Get agreement from the people on your calls.** Anthropic advises making sure everyone is OK with being transcribed before you add Claude or turn on auto-join. You can tell them what is kept: a transcript, a summary and screen descriptions, but no audio.

**Add Claude.** It joins in one of two ways, when someone adds it or when someone has auto-join on. You can add it to an upcoming meeting from your calendar in claude.ai. On arrival it appears as a participant and posts a notice in the call's chat.

**Come back later.** You can reopen meetings you were part of and ask Claude about them.

Setup steps are in the Help Center.